A tool call that Claude has requested but that has not started yet can still be refused in the Go SDK tool runner from Anthropic. Remove the tool while handling the message, and the call is answered with a "not found" error result; one that had begun before the removal is left to continue. Only a later `AddTools` call brings the tool back. Where the tool is a server tool, the sole effect is that the model is informed. The methods are `RemoveTools`, which takes the tool, and `RemoveToolsByNames`, which takes its name; both need `inline-tools-2026-09-15` in `Betas`.

```go
runner.RemoveToolsByNames("db_query")
```